Prompt cache read pricing on the Claude API comes in three levels across these models, each a multiple of the input price: 0.025x for Claude Fable 5.1 and Claude Fable 5.2, 0.05x for Claude Opus 5.5 and Claude Sonnet 5.5, and the standard 0.1x for Claude Haiku 5.5. A keep-alive request, which refreshes the 5-minute cache during a pause, costs little more than one read, so this rate affects whether it pays. Haiku 5.5 pays twice the relative rate of Opus 5.5 and Sonnet 5.5 and uses the any-model duration rules.